A farm cooperative's developer must justify rebuilding a harvest-report tool that pastes delivery records straight into each request. The manager wants numbers on both price and accuracy.

Anthropic ran a relevant test on Claude Platform: 25 aggregate questions (sums, filtered counts, group-bys and a date filter) over a 1,862-row public CSV, with reference answers computed by pandas. Neither approach used prompt caching.

| Approach with Claude Sonnet 5 | Correct | Run cost |
| --- | --- | --- |
| Table pasted into the prompt | 7 of 25 | $5.01 |
| Uploaded with the Files API, queried with code execution | 25 of 25 | $0.40 |

Pasted in, the table was about 91,000 input tokens on every request. The upload approach cost about a twelfth as much, and Claude Opus 5 showed the same pattern. The rebuild is to upload the records with the Files API and let the model query them through code execution.